**A file showed up in `review-notices/` and nobody was paged**

*Our alerting covers `review-cases/` only. Today I noticed a file in a prefix we never monitored. Did we miss something real?*

Probably, yes. That file is a Safety Notice, a message that Anthropic can write about your Safety Cases in Enterprise Frontier Safeguards (beta). A Safety Case is the request to investigate a set of messages, and a notice can be a request to respond, a warning or a question.

Each notice that Anthropic writes as a file gets its own object under `review-notices/` in the Case bucket, and both triage staff and reviewers need read access there. Extend your monitoring so that every new file in `review-cases/` and in `review-notices/` raises an alert, which lets your team respond promptly. Not every notice becomes a file; the Safety Cases API lists them all.